**When to retry delivering a tool answer to a Managed Agents session**

Some failed deliveries to a Claude Managed Agents session can never succeed, for example when the session was archived, so resending is pointless. Others deserve another attempt: statuses 408, 409, 429, any 5xx, and errors with no status code, which are handled as 500. The asyncio reference loop for custom tools in the Python SDK (Python 3.11+, `anthropic` 2.19.0+, beta sessions API) waits 10 seconds between those attempts with no limit, re-raises 401 and 403, and abandons the event on remaining sub-500 statuses. This logic wraps the `APIError` from `sessions.events.send`.

```python
status = getattr(error, "status_code", None) or 500
retry = status >= 500 or status in (408, 409, 429)
```